**Claude inside an advisor's office software**

Building a cash-flow or proposal model from scratch, changing plan assumptions while formulas stay intact, and bringing custodian and portfolio data into a review are Excel tasks that Anthropic describes for financial advisors. The product behind them is Claude for Microsoft 365, which covers Word, PowerPoint and Outlook too. For account history, live numbers and data drawn from a firm's own sources into Google Docs, Sheets or Slides, advisors open a side bar, and that product is Claude for Google Workspace.